**Q: We're adding Zoom video to a Unity app, and I assumed the Unity side creates its own Video SDK token at startup, so we wouldn't need a server. Is that how it works?**

No. In the implementation path described by the Unity Video SDK skill of the Zoom plugin (the partner-built Claude plugin in Anthropic's knowledge-work-plugins repository), the backend generates the token, and that token is short-lived. Token generation is step one of the path. Unity's work starts afterward, when it initializes the wrapper objects and event bindings and then joins the session with a session name and user identity. Because the token comes from the backend, the skill lists a backend token endpoint among its prerequisites for using the Zoom Video SDK in Unity.